**Starting a Claude dream with a gcloud access token**

Developers whose credentials come from `gcloud` can launch a dream, Claude's beta job for producing a reorganized memory store from past sessions, by passing an application-default access token as the bearer value. The workspace is chosen through the URL, where its ID follows `locations/global/workspaces/`. Version `2026-10-21` and beta value `dreaming-2026-04-21` travel as headers. The URL and headers below, plus a JSON body with `inputs` and `model`, form the Create a Dream request on Google Cloud (Anthropic managed).

```bash
https://claude.googleapis.com/v1/projects/$ANTHROPIC_GOOGLE_CLOUD_PROJECT/locations/global/workspaces/$ANTHROPIC_GOOGLE_CLOUD_WORKSPACE_ID/invoke/v1/dreams

-H "Authorization: Bearer $(gcloud auth application-default print-access-token)"
-H 'anthropic-version: 2026-10-21'
-H 'anthropic-beta: dreaming-2026-04-21'
-H 'Content-Type: application/json'
```